A wedding photographer's studio app on Claude Opus 5 has three functions: `get_order_info`, `send_email` and `create_invoice`. One workflow must always end in some action, and another must always mail the client. Chatty replies without an action break both.

The Claude Messages API parameter `tool_choice` has two forcing options, and each rules out a reply without a tool call. They differ in who selects. With `{"type": "any"}`, Claude picks among the tools, which suits the first workflow. With `{"type": "tool", "name": "send_email"}`, the developer names the tool and the others are not allowed, which suits the second.

Both options return a 400 error on Claude Fable 5.2 and 5.1, Claude Mythos 5.2 and 5.1, Claude Opus 5.6 and 5.5, and Claude Sonnet 5.6 and 5.5. On models that accept forcing, it works with adaptive thinking but returns an error with manual extended thinking.